**Why one action shows a colleague's name instead of Claude's**

Reviewing a project tracker's log, a program manager sees that most updates made by Claude Tag carry a service account's name, but one update that Claude performed is recorded under her colleague Tomás. She wonders whether the log is wrong.

The log can be correct, because Claude Tag has two modes of acting in channels. Normally Claude acts as itself, and each such action carries the service-account identity. The exception is a task that uses a member's personal connectors. Those run with that member's permissions and are recorded under that member's name.

If Tomás's personal connector handled that task, the update ran with his permissions and the tracker logged it as his. Searching a connected service's log for the service account finds only what Claude did as itself; work done through personal connectors appears under the members who own them.